Is a conversation manual or automated? A car rental firm's developer tags each cloud session one way or the other by testing whether its task ID is empty, then hopes to label the automated ones "Fleet report, Mondays".

The Compliance API's remote session list, for Claude Enterprise organizations with a `read:compliance_user_data` key, supports less than that. Its `scheduled_task_id`, prefixed `trig_`, is the ID of the Cowork scheduled task whose run started the session. That task might no longer exist. A `null` says only that no task is recorded, and a task may still have started or run in the session.

"No task recorded" is thus the accurate tag for `null`, and "manual" is not. No session field carries the task's name or schedule, so `GET /v1/compliance/apps/sessions/remote` cannot supply the friendly label.